Publishing a Claude Code plugin without filling in any submission form is possible by running your own marketplace, a JSON catalog that tells Claude Code which plugins exist and where to fetch them. You write one file that lists your plugin and add it to a git repository, and that step alone publishes the plugin. The plugin's repository can hold it, and so can a different repository. The file that does this job is `.claude-plugin/marketplace.json`.